A news aggregator runs summarizing agents in several environments on Kubernetes, each in its own namespace. Sessions have finished ahead of an upgrade of self-hosted Claude Managed Agents, and the operator needs to end the sandboxes cleanly while the servers remain up.

The dispatcher is the component that manages sandboxes. Stop it first, wait for its running pods to go away, and then delete the sandbox pods:

```bash
kubectl -n cma scale deployment cma-dispatcher --replicas=0
kubectl -n cma wait --for=delete pod -l anthropic.com/role=dispatcher \
  --field-selector=status.phase=Running --timeout=2m
kubectl -n cma delete pod -l anthropic.com/role=sandbox
```

Repeat the three commands for each environment, changing only the namespace after `-n`. The Deployment name, labels, and two-minute timeout stay the same. The servers are stopped after this step, because sandboxes stopped without a running server lose any memory store files that they haven't saved.